When members are blocked from Claude's Microsoft 365 connector by a device compliance check (error AADSTS53000), an administrator may be tempted to let multi-factor authentication (MFA) count in place of a compliant device. That change undermines the check. Anthropic's testing found that MFA proof travels with the stored connection just as the device record does, so every member can end up passing. Blocked members instead reconnect from a compliant device, in a browser signed in to the organization. The setting to avoid is a Conditional Access device policy in Microsoft Entra that requires a compliant device or MFA.